**Checking a URL before creating an agent-identity credential**

`https://mcp.example.com/mcp` passes every format rule for workload authorization grants, in beta in Claude Managed Agents. The same address would break the rules with a non-default port, a dot after the hostname, an embedded username or password, a non-public or non-ASCII hostname, or more than 2,047 characters. A URL pointing to an MCP tunnel is also excluded. These rules govern the `wag` credential's `mcp_server_url` field (Java `mcpServerUrl`, PHP `mcpServerURL`, C# `McpServerUrl`, Go `MCPServerURL`).